A museum's web developer has just upgraded the model behind a visitor chatbot and wants to know which cleanup tool to use first. Anthropic's article "Reducing cost and improving performance with Claude Platform" suggests a starting point among three claude-api skill commands in Claude Code:

```
/claude-api prompt-audit
/claude-api cost-optimize
/claude-api hillclimb
```

After migrating to a frontier Claude model, Anthropic suggests starting with `prompt-audit`. It scans the prompts, skills and tool descriptions in the working directory, whether application code that calls the Claude API or Claude Code configuration such as CLAUDE.md and skills, and removes common anti-patterns that hobble frontier models. `cost-optimize` is for a cost audit of an application that uses the Claude API. `hillclimb` is for an iterative search over cost and performance, and it works from an evaluation that the developer provides.